**Q: Can Claude tell me which of our seats nobody uses, and which teams get the most out of it?**

Yes, through analytics chat, which Enterprise plan users with analytics dashboard access can use to ask about their organization's usage. On seats and users, it handles questions like "What's our seat utilization rate?", "Which seats haven't been used in 30 days?", "Who are our top spenders?", "Who are our least active users?" and "How many pending invites do we have?"

On groups and teams, try "Show me spend by group," "Where are we getting the most value per seat?" or "Which teams doubled their Claude usage this month?" Lists of individual users, such as inactive seats, return up to 20 users at a time.